`exit $LASTEXITCODE` should not end the command of a Claude Code PowerShell hook on Windows, including in Claude Desktop on 3P. If the program can't start, it exits with 0 and the tool call goes ahead, even with `"onFailure": "block"` on the hook. A related trap is wrapping the program in a script: a script whose last line runs a program ends with 0 even when that program exits with 2, the code that blocks a `PreToolUse` call. Start the program from the hook's command instead:

```json
"command": "& \"C:\\path\\guard.exe\""
```